A smart greenhouse controller queues up the actions its agent requests and works through them one at a time. A grower interrupted the session midway, yet a minute later the queue opened the vents anyway, acting on a request that was no longer live.

The controller is built on Claude Managed Agents (beta), where custom tools such as the vent control are run by the developer's application. A custom tool call can close before the application gets to it, and an interrupt is one way this happens. The rule for such calls is to skip them.

The queue worker therefore has two things to confirm before moving hardware. One is the call's `evaluated_permission` outcome: `allow`, or `ask` followed by the application's own approval. The other is that the call has not closed while it sat in the queue. A closed call is dropped without running.